# Worked example: restoring the `claude` command on a Mac running Zsh

Priya installed Claude Code, but her terminal answers `command not found: claude`. She starts by checking that the program exists:

```bash
ls -la ~/.local/bin/claude
```

A listing for the file appears, so the program is in place. Had she seen `No such file or directory`, there would have been no native install. She would then have installed Claude Code or, if it had come from npm, Homebrew or a Linux package manager, checked for conflicting installations.

Her next question is whether the folder is in PATH, the list of directories that the shell searches:

```bash
echo $PATH | tr ':' '\n' | grep -Fx "$HOME/.local/bin"
```

Nothing prints, which means `~/.local/bin` has to be added. A result like `/Users/you/.local/bin` would have meant that the folder was already in PATH and sent her to look for conflicting installations.

Zsh is the macOS default, so she applies the permanent, one-time fix to `~/.zshrc`:

```bash
printf '\nexport PATH="$HOME/.local/bin:$PATH"\n' >> ~/.zshrc
source ~/.zshrc
claude --version
```

The `printf` command is silent when it works, and `source` applies the line to the current window. Reopening the terminal would do the same. Bash on Linux takes these commands with `~/.bashrc`, while fish and Nushell need their own configuration syntax and a terminal restart.

Her editor's built-in terminal still can't find `claude`, because it takes its PATH from the editor. Quitting and reopening the editor fixes that. If new windows had failed too, `grep -n '.local/bin' ~/.zshrc` would have shown whether the line was saved, and `echo $0` would have shown which shell she was really running.